During code review at a craft-brewery supply company, a Java engineer flags a change to the ordering assistant. The change plugs the team's own HTTP client into the Anthropic SDK through `ClientOptions.builder().httpClient()`. She worries that the two interceptors which annotate and log Claude requests will now be skipped, and proposes copying their logic into the new client.

The copy is unnecessary. Interceptors are the Java form of SDK middleware, registered with `.addInterceptor(first).addInterceptor(second)`. A custom HTTP client does not bypass them. The HTTP client sits at the end of the chain, and a request gets there only once every middleware has run its "before" code, the part ahead of `nextClient.execute(request, requestOptions)`.

The team's client therefore receives the request already annotated. Its response then travels back through `second` and `first` before the SDK gets it.